**Q: Which connections do the email, hiring and customer-ticket skills in Anthropic's Small Business plugin depend on, and what happens without them?**

Each has a requirement for its connected path and a fallback that needs no connector. The `inbox-manager` skill requires Gmail or Microsoft 365, and otherwise works from pasted or forwarded email text. The `hiring-screener` skill requires Mail, the plugin's category for Gmail or Microsoft 365, plus Calendar; without them it takes resume uploads and produces drafts that you send manually. The `ticket-deflector` skill accepts any one of three options: a payments connector (PayPal, Square or Stripe), a CRM, or Mail. With none of those connected, it works from pasted text.